**Q: I ran `/logout` in a second terminal, assuming it only affected that window. Now my first Claude Code session says this. Why?**

```text
Remote Control disconnected — Signed out of Claude — run /login, then /remote-control
```

Signing out applied to the machine's saved login, and your Remote Control connection relied on it. `Signed out of Claude` means you signed out on this machine, and `/logout` in another terminal is a typical way that happens. With no saved login remaining, Claude Code has nothing to renew the Remote Control connection with, so it stops the connection. The local session keeps going. Run `/login`, then `/remote-control`, as the line says.